# Whose credentials, and what may they do?

On a cloud platform, the Anthropic Terraform provider acts with that cloud's credentials. It helps to separate three questions: where the credentials come from, which account they belong to, and what they are permitted to do.

**Origin.** The `platform` argument in the provider block settles this. A value of `"aws"` (Claude Platform on AWS) or `"bedrock"` (Claude Managed Agents on Amazon Bedrock) makes the provider sign requests with AWS credentials. It takes them from the default AWS credential provider chain, or from the profile that `aws_profile` names. A value of `"google_cloud"`, for Claude Models on Google Cloud (Anthropic managed), makes it authenticate with Application Default Credentials.

**Ownership.** Both AWS-based platforms require `aws_account_id`, for example `aws_account_id = "123456789012"`. The provider compares that value with the account of the credentials it found and stops on a mismatch. A shell that happens to hold another account's credentials therefore can't drive changes there.

**Permission.** Belonging to the right account is not sufficient on Claude Platform on AWS. The same credentials must also carry the permissions in the platform's IAM policies.

Google Cloud expresses permission through roles. The account behind the Application Default Credentials needs an IAM role on the project set in `google_cloud_project`. Some resources reach beyond one workspace and act on the entire organization; `anthropic_workspace` and `anthropic_external_key` are examples. A configuration that manages those needs `roles/claude.admin`.